**Setting `drop_block` or `error` on a replayed request**

`drop_block` and `error` tell the Claude API how to treat a thinking block that fails the preserved-thinking check, which ties each block to the history that produced it: lose the reasoning after the edit point, or fail the request. Setting either value on a replayed request opts in that single request. A test slice can therefore be measured while the rest of production is untouched. Keep the field out of production code until the fixes for the harness's history edits have landed.